**Whole-tool `Bash` allow rules and protected files in Claude Code**

Whole-tool `Bash` allow rules, along with allowing hooks, were changed in Claude Code 2.1.287. When a shell command writes to a file that Claude Code's file tools refuse outright, these rules and hooks now lead to a prompt, and the write is not simply run. The files named in the changelog are the Anthropic profile store and the host credentials file.